Priya runs a two-person startup that sells a scheduling tool for dog groomers. Her web app works, but visitors to her landing page keep asking what it looks like in use. She wants a short narrated clip of the app and has never edited a video.

Screen Browser is built for this kind of job. It is a plugin listed in the Claude marketplace on claude.com, and its listing says it records demo, tutorial and promo videos of a web app, with AI voiceover. The spoken narration Priya wants is therefore part of what the plugin is described as producing, along with the recording itself.

To get it, she opens the listing at https://claude.com/marketplace/plugins/screen-browser and uses the "Add to Claude" link, which opens in a new tab.